At a bicycle rental company, Mateo copies booking data into prompts by hand whenever he wants Claude to answer a question about availability. He would prefer that Claude call his own functions on Amazon Bedrock, and he wants to learn each step.

The tool use module of the Claude Academy course "Claude with Amazon Bedrock" is the place to study this. Its lessons cover tool functions, JSON Schema for tools, handling tool use responses, running tool functions, sending tool results and multi-turn conversations with tools. Later lessons cover adding multiple tools, batch tool use, structured data with tools, flexible tool extraction and the text editor tool. Mateo can follow the earlier lessons for a single availability function, then take "Adding multiple tools" when he adds a pricing function. A quiz on tool use closes the module.